**Annotated snippet: what `sessions.create` checks about MCP servers (Python SDK)**

This code defines a Claude Managed Agents (beta) agent on `claude-opus-5-6` with one Model Context Protocol (MCP) server, then opens a session. `environment` and `vault` already exist.

```python
agent = client.beta.agents.create(
    name="GitHub Assistant",
    model="claude-opus-5-6",
    mcp_servers=[
        {"type": "url", "name": "github", "url": "https://api.githubcopilot.com/mcp/"},
    ],
    tools=[{"type": "mcp_toolset", "mcp_server_name": "github"}],
)

session = client.beta.sessions.create(
    agent=agent.id,
    environment_id=environment.id,  # (1)
    vault_ids=[vault.id],           # (2)
)                                   # (3)
```

**(1)** The environment's networking is consulted during this call. Under `limited` networking, `api.githubcopilot.com` has to appear in `allowed_hosts`; otherwise the request returns a 400 error. Setting `allow_mcp_servers` to `true` in the environment's networking switches this host check off, so an unlisted MCP host no longer produces that 400.

**(2)** Credentials for the server enter here, as a list of IDs of vaults (preregistered credential collections). Other SDKs spell the parameter `vaultIds` (Java), `vaultIDs` (PHP), `VaultIds` (C#) or `VaultIDs` (Go).

**(3)** A clean return says nothing about whether the server answers or accepts the credential, because neither is validated at creation. A failure of that kind is reported as a `session.error` event carrying a `retry_status` and the server's `mcp_server_name`, which would be `github` here. That field is `mcpServerName` in Java and PHP, `McpServerName` in C# and `MCPServerName` in Go.

On Amazon Bedrock, AgentCore Gateways replace server URLs, so the `url` entry above doesn't carry over.